During testing of a warehouse assistant, Aiko notices stray braces and quotation marks appearing in the chat window. Her front end prints every streamed piece it receives from the Claude API, whatever that piece contains.

The fix is to tell apart the two types of content block delta. A delta is an incremental update to one block of a streamed reply, delivered in a `content_block_delta` event. As recorded in the evaluation set of the Claude Cookbook's Retrieval Augmented Generation guide (July 2, 2024), the types are:

- A text delta, which carries a text string.
- An input JSON delta, whose `partial_json` field carries part of the JSON object for a tool's input.

Aiko should display the strings from text deltas. She should collect the `partial_json` pieces separately and parse them as one object after the `content_block_stop` event.